"How monday.com transformed its platform into an agent-first product where humans and agents collaborate" is a claude.com article by Aleksandra Todorova, dated August 20, 2026. It reports that monday.com, a work management platform, hit a ceiling with add-on AI features and then rebuilt its platform around Claude, Anthropic's AI. The rearchitected product follows a human-agent collaboration model in which AI is woven into work at every level.